**What the cloud move of a scheduled task sends off the computer**

When Claude Desktop moves a scheduled task to run in the Claude Enterprise cloud, the move sends the task's settings, such as its name, prompt, model and schedule, along with the paths of any folders and files that the task uses. The move doesn't send those files. Claude Desktop also keeps a paused copy of the task on the computer. Later runs are a separate matter: the contents of files that a run reads go to Anthropic.